**Structured outputs can't share a request with a prefill**

Structured outputs make a Claude response follow a schema, and a Messages API request turns them on with `output_config.format`. On Claude 4.5 and earlier models, the feature conflicts with prefilling, the practice of ending `messages` with an `assistant` message for Claude to continue. If both appear in one request, the Claude API answers with a 400 error and explains the cause in the error's `message`. Models outside that group return a 400 error for any prefill, with or without a schema.